`StdioServerParameters` is the class in the Model Context Protocol (MCP) Python SDK, version 2.4.0 or higher, that describes the command used to start an MCP server: the executable in `command` and its arguments in `args`. When one of these objects is passed to `Client`, the SDK launches the server as a subprocess, talks to it over stdio (standard input and output), and agrees a protocol version with it.

```python
from mcp import Client, StdioServerParameters

server_params = StdioServerParameters(command=server_command[0], args=server_command[1:])
client = Client(server_params, mode="auto")
```

Here `server_command` is a list holding the command followed by its arguments, and `client` is entered as an async context.